Six months into his PhD, a student has optimized buffers, ordered reagents and collected papers that support his hypothesis. His committee asks what he has done that could prove him wrong.

Three principles in the risk assessment skill of Anthropic's bio-research plugin speak to him. "Try to Convince Yourself You're Wrong" sets the goal as critical evaluation, not confirmation bias. "Ignore Everything But Key Risk Points" warns against being distracted by easy tasks, because the high-risk assumptions aren't going away. "Early and Often" calls for designing go/no-go experiments at the earliest feasible moment. A go/no-go experiment is the most direct test possible of an assumption, even if crude, with a result defined in advance that means "go" and one that means "pivot" or "stop."

His next step is to pick his riskiest assumption and design that test now.